Availability of risk detection, the feature that flags risky agent sessions, depends on how a self-hosted Claude Managed Agents server is set up. It isn't available in any of these cases:

- You use your own authorization service.
- The server is set up for several tenants.
- The server is set up to reject calls with no workspace.

The documentation in your release's archive covers the tenant and workspace settings.